**Q: Code review question. A teammate wraps every Claude Files API upload in `new BinaryContent { ... }`, while I just assign the stream. We're on the Anthropic C# SDK. Who's right?**

Both forms are valid. `BinaryContent`, the type that carries the upload's bytes, converts implicitly from `Stream` and from `byte[]`, which is why your direct assignment works.

Your teammate's form does something extra. Building the object yourself is how you set the file name and the content type:

```csharp
var content = new BinaryContent
{
    Stream = File.OpenRead("invoice.pdf"),
    FileName = "invoice.pdf",
    ContentType = new("application/pdf"),
};

FileMetadata meta = await client.Files.Upload(new FileUploadParams { File = content });
```

Use the explicit construction with `Stream`, `FileName` and `ContentType` whenever you want to specify those values. Calling `client.Files` with no beta header needs SDK 12.41.0 or later.